A graduate student named Tobias keeps adding instructions to his prompt. He uses a less capable Claude model for a tangled literature analysis and hopes that enough coaching will make it reason like a larger one. The extra background helps with the facts, but the judgment calls stay shallow.

The setting he needs to look at is the model itself. Choosing a Claude model (Fable, Opus, Sonnet or Haiku) sets the capability available for a task: the knowledge, reasoning and judgment Claude brings to it. A model can be given context or steered, but its overall knowledge base and capabilities are fixed. Once Tobias has checked that his prompt and files are complete and has raised the effort level, which signals how hard the model should work, the remaining step is to switch to a larger model such as Opus in the model menu next to the send button.